**I installed the Product Counsel Plugin from claude-for-legal. The launch-watcher agent says it runs daily, so it will kick off by itself every morning, right?**

No. The launch-watcher agent is meant to be run daily, but its definition file states that Claude Code agents do not self-schedule. You have to arrange the invocation yourself with a morning reminder, and the file suggests a calendar block, a cron job or a team ritual. On each run, the agent pulls tickets from your Jira or Linear launch tracker whose launch dates fall in the next 30 days and looks for those likely to need legal review.